Claude's requests go only to MCP tunnels owned by the organization, and only after the proxy's server certificate has been validated against the organization's certificate authority (CA). Tunnel access is restricted so that nobody but Anthropic can send requests. An organization reviewing who handles what for a Claude Enterprise MCP tunnel will find those three duties on Anthropic's side of the shared responsibility model.